**New to the Claude API here. What's the basic skeleton for running tool calls myself in Go? Do I send the tools once at the start?**

Send them on every request, together with the message history. With the Anthropic Go SDK, create a client, start the history with the user's message, and call the Messages API inside a `for` loop:

```go
client := anthropic.NewClient()
messages := []anthropic.MessageParam{
    anthropic.NewUserMessage(anthropic.NewTextBlock("What is 2 + 3?")),
}
for {
    resp, err := client.Messages.New(context.Background(), anthropic.MessageNewParams{
        Model:     "claude-opus-5-6",
        MaxTokens: 16000,
        Messages:  messages,
        Tools:     tools,
    })
    if err != nil {
        log.Fatal(err)
    }
    messages = append(messages, resp.ToParam())
    // check resp.StopReason, run tools, append results or break
}
```

Here `tools` is your `[]anthropic.ToolUnionParam`. The `messages` slice grows on each pass with the assistant's reply and your tool results.